**Q: I saw something called email-sequence in Anthropic's Marketing plugin. What does it actually produce?**

The email-sequence skill belongs to the Marketing plugin in Anthropic's knowledge-work-plugins GitHub repository. It designs and drafts multi-email sequences, meaning a series of related emails planned as one flow. Its output covers full copy for the emails, their timing, branching logic, exit conditions and performance benchmarks.

The skill's description names the situations it is meant for. One is building an onboarding, lead nurture, re-engagement, win-back or product launch flow. Another is needing a complete drip campaign that comes with A/B test suggestions. A third is mapping a sequence from start to finish with a flow diagram.